Two features are due on Friday, and Tomás, a data engineer, wants Claude Code building both today. He pictures switching branches back and forth in his single project folder and can't see how two sessions could each have their own branch open.

Git worktrees answer this. A worktree is a complete copy of a Git-managed project in its own directory, and each one corresponds to a separate branch:

```
Folder One (branch feature_a)     Folder Two (branch feature_b)
  main.py                           main.py
  tools/document.py                 tools/document.py
  tools/math.py                     tools/math.py
```

Both folders contain the whole codebase. Tomás runs one Claude Code instance in Folder One and a separate instance in Folder Two. They work in total isolation, so an edit to `tools/math.py` on `feature_a` leaves the copy on `feature_b` untouched until he merges.